Placing `{"type": "advisor"}` among the roster entries in `subagents.predefined_agents` is the wrong way to give a Claude Managed Agents (beta) agent a model to consult during its turn. When the `multiagent` block has the `multiagent_20261001` type, the roster lists delegate agents only, and the consulted model gets a dedicated member beside `subagents` and `workflows` in the same block. That member is `advisor`:

```text
advisor: {"type": "enabled", "model": ...}
```

Replace `...` with the chosen model. On Amazon Bedrock, neither this block type nor advisor models are available.